A team that already runs heavy standard-speed traffic on a Claude model can't assume those limits describe its `speed: "fast"` requests. The Claude API tracks such requests under different rate limits, and it also caps their usage growth under different ramp limits (the caps on how quickly token usage may rise), even when the model is the same one. The feature behind this setting is fast mode, and its dedicated rate limits hold for every model that offers it. Claude Platform on AWS doesn't offer fast mode.